An astronomy club's telescope-planning bot asks for caching on its opening request only, expecting the server to remember the setting. The developer wants every later turn cached too.

The bot uses message threads, a Claude Messages API beta (header `message-threads-2026-08-12` on every request) that stores earlier turns but caches nothing by itself. To cache each turn, send a top-level `cache_control` on every request: the create request and each continue request. It is a fixed field of the thread, and a change to a fixed field returns a 400 `thread_fingerprint_mismatch`. The API applies it to the last cacheable block of each request's `messages`.

Early turns may still show no caching. Nothing is cached until the full conversation, together with `system` and `tools`, reaches the minimum cacheable length. What counts is that total, however small an individual continue request is.